The scope `delete:compliance_user_data` is kept apart from the read scopes in the Claude Compliance API so that read-only audit keys cannot delete content. It is required for a `DELETE` on chats, files, projects or code artifacts, while reads of user content rely on `read:compliance_user_data` or `read:org_audit`. A Compliance Access Key without it receives a 403 `permission_error`:

```text
Missing required scopes. Got: ['read:compliance_user_data'] Needed: ['delete:compliance_user_data']
```

Scopes cannot change after creation, so create a new key with the delete scope selected.